"The JSON diff is empty," reports an engineer on a chess-coaching app, yet the Claude API insists that a retry "does not match the original refused request." The retry carries the token from a refusal, which fallback credit (beta, `fallback-credit-2026-07-01`) uses to credit what the first model read from its cache.

Two causes are easy to overlook.

1. **Betas differ.** A beta sent on only one of the two requests can fail the match with the same message as a body difference. A diff of bodies won't reveal it, so log both `anthropic-beta` headers and send the same betas on both requests.
2. **Thinking blocks were removed.** Check whether application code stripped them out while building the retry. The requests to compare are the ones actually sent.

If the original request can't be restored, retry without the token.